**What does the Claude API actually do with a PDF?**

*I've built document pipelines before, and they usually strip out the text and feed that to the model. I figure Claude's PDF support works the same way. Correct?*

Only partly. Text extraction is one of two things that happen when you send a PDF in a `document` block. The system turns every page into an image, and it also extracts the text of each page and supplies that text alongside the matching page image. What reaches the model is therefore a combination of text and images for each document. PDF processing is supported by all active Claude models, including Claude Opus 5.6 (`claude-opus-5-6`), and it relies on Claude's vision capabilities.